`/code-review --stack` is a Claude Code command that reviews a branch together with the branches it is stacked on, all in one run. Findings come back grouped by branch. Adding `--comment` sends each finding to the pull request of the branch it belongs to. Anthropic shipped the option the week of December 14–18, 2026.

```
/code-review --stack
/code-review --stack --comment
```